**I generated our Safety Case response with Windows PowerShell 5.1. The JSON looks fine in an editor, but Anthropic acts like we never answered. Why?**

A byte order mark is the likely cause. Windows PowerShell 5.1 adds one, which makes the file invalid, and Anthropic then treats it as no response.

In Enterprise Frontier Safeguards (beta), the response file, in which you report your findings on a Safety Case, has these format and storage requirements:

- It is plain JSON of at most 256 kB.
- It has no byte order mark.
- No key appears twice.
- It uses your bucket's default encryption.

Rewrite the file without the mark and upload it again. Replacing it is allowed until Anthropic reads a valid response, but a file written after the case closes is ignored.